**Picking the right field from a streamed delta**

No single field name holds the payload of every delta in a Claude Messages API stream, so a handler has to check the delta's `type` first. A `text` string comes with `text_delta`, and a `thinking` string with `thinking_delta`. A `partial_json` value, which is a string rather than a parsed object, belongs to `input_json_delta`. A `citation` object belongs to `citations_delta`, and a `signature` string to `signature_delta`. These five variants are the possible values of `delta` in the `content_block_delta` event.